**Q: I keep seeing "one-shot" and "multi-shot" in prompting discussions about Claude. What does that actually mean?**

Both terms describe putting examples in your prompt. You give Claude sample input/output pairs, each showing an input and the response you would want for it, and Claude uses those pairs to guide its own responses. "One-shot" means you supply one pair, and "multi-shot" means you supply several. For a tweet classifier, one pair might be the input "Great game tonight!" matched with the output "Positive". Providing examples this way is one of the most effective prompt engineering techniques available when you work with Claude.